Confirming that the current organization holds no protected health information (PHI) is the wrong move for some companies, whether an admin does it in the Verification Portal or through the Anthropic account team. It applies to any company that has Legacy Zero Data Retention (ZDR) alongside a Business Associate Agreement (BAA) with Anthropic. Such a company sets up the Enterprise Frontier Safeguards (EFS) beta for Claude in a new organization instead.